**How many accounts a Claude Approvals rule requires**

To require a certain number of accounts on a pull request, a rule in `.claude/approvals.yml` writes that number in its verdict. Claude Approvals accepts any number from `0` through `16`, or, for finer control over who counts, a list holding at most eight sets. The field that holds either form is `seats`. A requirement of one account can be met by the person who wrote the pull request, because authors are able to fill a seat.

```yaml
verdict: { claude: approves, seats: 1 }
```